"Review Critical Files" is the path-filtered example workflow in the Claude Code Action solutions guide. Its prompt asks Claude for a security-focused review with emphasis on authentication and authorization flows, input validation and sanitization, SQL injection or XSS vulnerabilities, and API security best practices. Detailed security findings are to be posted as PR comments. The workflow allows two tools:

```yaml
claude_args: |
  --allowedTools "mcp__github_inline_comment__create_inline_comment,Bash(gh pr comment:*)"
```